Choosing among TRES Finance's reports means knowing each one's API type, which Excel tabs it has, which columns matter, what it is mainly used for and which other reports relate to it. Those details are collected in a report catalog that calls itself a complete reference for all 18 TRES Finance reports. The catalog ships with tres-report-advisor, the skill that recommends a TRES report inside the official TRES Finance plugin for Claude Code, which handles transaction analysis, ledger management and blockchain accounting workflows.